**I assumed that listing a server in `sshConfigs` enables SSH and approves that host. The connection shows up in Claude Desktop but won't connect. Why?**

`sshConfigs` does neither of those things. The key only adds named connections to the environment picker; it doesn't turn SSH remote sessions on. Which hosts are allowed is decided by a separate key, `sshHostAllowlist`. When a pre-configured connection's resolved hostname matches no entry in that list, the connection still appears in the picker, but Claude Desktop refuses to connect to it. Seeing the name therefore doesn't prove that the host is allowed. Confirm that SSH remote sessions are on, then add a matching entry, such as `*.dev.example.com` for the host `build01.dev.example.com`.